Halfway through building a research desk that reads SEC filings, a junior developer has spent an hour on one unfinished piece of code and cannot get it working. He wonders whether he may look at an answer, and whether the answer files are somehow already running inside his app.

In the Research Desk workshop (anthropics/cwc-workshops), the unfinished pieces are `TODO(workshop-N)` stubs, and `research-desk/solutions` contains their finished versions. He has two options: compare his file with the matching one in the solutions folder, or copy that file over the one in the app.

The answer files are not already running. The solution copies are excluded from the app's build, because they are reference material, not code the server runs. To run a finished version, he has to copy it over the app's file at the same path.